**Q: I'm new to the math-olympiad plugin. I'd guess the strongest model gets the most parallel attempts at a problem, since it's the one most likely to succeed. Is that how it works?**

It works the other way round. In the math-olympiad skill, a Claude Code plugin for competition math in anthropics/claude-plugins-official, the defaults in `model_tier_defaults.md` give the Haiku tier 12 parallel solvers, the Sonnet tier 6 and the Opus tier only 4. The file calls the Haiku setting a "wide fan" and explains that each individual Haiku solve is weaker, so the skill casts a wider net. For Opus, the file treats each sample as strong and puts the effort into a harder adversarial verification pass instead.